`[unsupported result type: {block.type}]` is the placeholder text that the Python "Build an MCP client" tutorial (MCP Python SDK 2.4.0 or higher) sends to Claude when a Model Context Protocol tool result contains a block the model cannot take, such as audio. It comes from the final `else` branch of `tool_result_content`, the function that converts MCP blocks to Messages API blocks. The block is replaced rather than dropped so that the model knows something was there.

```python
else:
    content.append({"type": "text", "text": f"[unsupported result type: {block.type}]"})
```